The standardized software development lifecycle at Garner Health, as Anthropic reported on August 7, 2026, takes a Claude Code agent through a sequence of steps. The agent picks up a task, explores the context it has access to, and commits context files to the repository. Next it runs "antagonistic research," a stage in which it pressure-tests its own assumptions, and then it moves on to implementation. It pauses for a human only when it needs context it can't find on its own.